A payments company writes services in Go, Java, and PHP. A developer there has hand-rolled HTTP calls for listing the members of its Claude organization, because she didn't know where the Anthropic SDKs keep these operations.

The Admin API, which manages organization members, workspaces, invites, and API keys, is exposed on the SDK client under an organization namespace. The spelling depends on the language:

| Language or tool | Entry point |
| --- | --- |
| General form, as in Python | `client.organization` |
| C#, Go | `client.Organization` |
| Java, Rust | `client.organization()` |
| PHP | `$client->organization` |
| `ant` CLI | `ant organization` |

Her Go service therefore starts from `client.Organization`, the Java one calls `client.organization()`, and the PHP one uses `$client->organization`. For work in a terminal, the `ant` CLI offers the endpoints under `ant organization`. In Python, fetching organization info reads:

```python
client = anthropic.Anthropic()
organization = client.organization.retrieve()
```